A recipe chatbot on Claude Haiku 5.5 runs with thinking set to `disabled`. When its developer tries dialing up how hard the model works for one tricky meal-planning turn, the request comes back with a 400.

The cause is a condition on per-message `effort`, the beta feature (`mid-conversation-output-config-2026-07-01`) that sets `effort` through a system message's `output_config`. On Claude Haiku 5.5 and Claude Sonnet 5.5 it works only with thinking on. Haiku 5.5 returns a 400 with `disabled`, and Sonnet 5.5 returns a 400 with `between_tools`. Turning thinking on removes this error for the chatbot.

Another route is picking a different supported model. The full list is Claude Fable 5.2, Mythos 5.2, Fable 5.1, Mythos 5.1, Opus 5, Opus 5.6, Sonnet 5.6, Opus 5.5, Sonnet 5.5 and Haiku 5.5, and some platforms, such as Amazon Bedrock, cover only part of it.